Seeing an event in progress, ahead of its finished form, is opt-in on the Amazon Bedrock session stream of Claude Managed Agents (beta). Two event types can be previewed, `agent.message` and `agent.thinking`, and the previews arrive as `event_start` and `event_delta` deltas. A type that the client does not ask for gets no preview. The client asks by adding the repeatable query parameter `event_deltas[]` to `GET /anthropic/v1/sessions/{session_id}/events/stream`, once for each wanted type.